`if flag: system += ...` is a Python pattern to search for when reviewing Claude API prompt caching. Appending sections to the system prompt under conditions means that every combination of flags renders a distinct prefix, and the cache matches prefixes byte for byte. The code below can yield four different system prompts from two flags, which splits the cache four ways.

```python
system = base_prompt
if verbose:
    system += verbose_section
if expert:
    system += expert_section
```